Connecting Claude to a user's own Machine is the purpose of a plugin found among the marketplace listings on claude.com. That listing shows the "Anthropic verified" mark. The plugin is called The Machine, and it is credited as "Made by The Machine", so the product and its maker share one name.